**Q: We have Claude API clients in TypeScript, C# and Java. All three suddenly treat beta message content as possibly missing. Can a message really be empty?**

One kind can. In the SDKs for API version `2026-10-21`, `BetaMessageParam` is a union of user, assistant and system types, and content is optional on the beta system type. Code that reads a message of unknown role has to allow for its absence. Each language expresses this in its own way:

- TypeScript (`@anthropic-ai/sdk` v1): `content` on a `BetaMessageParam` can be `undefined`.
- C# (`Anthropic` v13): `BetaMessageParam.Content` can be `null`.
- Java (v3, beta): `content()` returns an `Optional<BetaMessageContentParam>`.

Outside beta, Java v3's `content()` gives you a plain `MessageContentParam` with no `Optional` wrapper.